An organization that wants to know when an owner switched Claude's memory on or off for everyone can find a record of it, though there is no record of a member editing their own memory. The memory entries themselves come with standard conversation history exports, and access to them falls under standard conversation access logging. The record of owner changes comes from audit logging, which only Enterprise plans have.